With an API key, a Foundry resource name and a deployment name in hand, a Python program has what it needs to reach Claude in Microsoft Foundry. The key and resource name configure the client, while the deployment name goes in `model` (below, the default name for a Claude Opus 5.6 deployment). The class that takes these inputs is `AnthropicFoundry`, imported from `anthropic`.

```python
import os
from anthropic import AnthropicFoundry

client = AnthropicFoundry(
    api_key=os.environ.get("ANTHROPIC_FOUNDRY_API_KEY"),
    resource="example-resource",  # your resource name
)
reply = client.messages.create(
    model="claude-opus-5-6",
    max_tokens=1024,
    messages=[{"role": "user", "content": "Suggest a name for a bakery."}],
)
print(reply.content)
```